**Tool files in `ant apply`**

Tool files are YAML or JSON files named by a path or glob (wildcard path) under a Claude API agent's `tools`. Unlike other paths in an `ant apply` project (`ant` CLI 1.30.0 or later), these don't point at resources. Each file contains a single tool or a list of tools, and its contents are inserted into the `tools` list exactly where the path appears. Store them in a subdirectory like `agents/tools/`: the command refuses to insert any file it would also read as an agent.